I've been reading how the meeting prep workflow handles connector status. When the connector list comes back with entries, which field matters?

The `/pre-meeting` skill in Anthropic's Claude for Financial Advisors plugin tells Claude to read `enabledInChat` in the entries that `ListConnectors` returns, not `connected`. An entry showing `connected: true` together with `enabledInChat: false` describes a connector that is authenticated but switched off for the current chat. In that case Claude tells the advisor that they can enable it in this chat, instead of reporting the system as unconnected. If the `connected` field is missing or `null`, the skill treats the status as unknown, and Claude should not describe that connector as disconnected.